**I count every non-null `cache_miss_reason` from Claude's Messages API as a prefix change and correlate it with cache reads. Any flaw in that?**

Two of the six types shouldn't be counted. In cache diagnostics, `previous_message_not_found` and `unavailable` both mean that no comparison was produced, so neither can be interpreted together with `usage.cache_read_input_tokens`, whether that number is high or zero.

`previous_message_not_found` says no stored fingerprint exists for the `previous_message_id` you supplied, which is not evidence that the request changed. `unavailable` says diagnostic information wasn't available for the request.

Only the four `*_changed` types identify a divergence point. In Python:

```python
diag = response.diagnostics
if diag is not None and diag.cache_miss_reason is not None:
    if diag.cache_miss_reason.type.endswith("_changed"):
        print(diag.cache_miss_reason.type, response.usage.cache_read_input_tokens)
```